A permission mode, a list of disallowed tools, a settings file or an MCP configuration given to `claude` ahead of the `remote-control` verb would not apply to the sessions that Claude Code's Remote Control server starts. Claude Code doesn't drop such a flag; it declines to start. Examples are `--permission-mode`, `--disallowed-tools`, `--settings`, `--setting-sources` and `--mcp-config`. The message identifies the offending flag and, for `--settings`, begins like this:

```text
Error: `--settings` before `remote-control` is not carried over to the sessions Remote Control starts, so Remote Control refuses to start rather than drop it
```